A regional supervisor for a parking operator wants to check time-off requests and staff qualifications through Claude. Before installing anything, she asks which kinds of lookups the connection to her Celayix data offers.

The Celayix plugin in the Claude marketplace, made by Celayix, provides eight tools:

```
read_employees
read_shifts
read_customers
read_sites
read_services
read_shift_log
read_time_off_requests
read_qualifications
```

Her two needs match `read_time_off_requests` and `read_qualifications`. The other six cover employees, shifts, customers, sites, services and the shift log. She does not log in to each tool: the plugin connects the LLM to the hosted Celayix MCP server, she authenticates once with a Celayix MCP token generated via the Celayix Token API, and sessions are generated automatically. She can then ask natural questions such as "show shifts for next week".